The project plan at a courier company lists three tasks for adding attachment screening on claude.ai: deploy a second URL, generate another secret, and choose separate outage behavior. A server that reviews employee prompts is already running.

All three tasks can come off the plan. The existing server handles Inference hooks prompt checks, and file checks use the same endpoint, the same signing secret and the same **Failure handling** setting. File checks, in beta for Claude Enterprise organizations, let that AI security server allow or deny a file that a member uploads on claude.ai.

The real work is inside the current service. Once **Check files** is on, it also receives file frames, the requests that describe an uploaded file, and it needs logic to return a verdict for them. Whatever **Failure handling** does when the server doesn't answer now applies to uploads as well as prompts.